"I updated to the version that was supposed to log me in, but I still need my own Google Cloud credentials," a data engineer at a retailer tells her admin. She has Claude Code 2.1.345.

The admin should look at the sign-in flow in the Enterprise Admin Console. If **Workforce Identity sign-in flow** or **Entra ID sign-in flow** is `broker`, Claude Code 2.1.345 and later signs developers in to the cloud provider only after the admin allows browser sign-in in place of the broker. Until then, each developer needs their own Google Cloud or Azure credentials, just as on earlier versions.

Allowing browser sign-in is optional, so the retailer can leave things as they are and have developers keep their own credentials. If the admin does allow it, the change needs a redirect URI that ends in `/gateway-sign-in/callback`.